**Which headers follow-up requests need after adding a server tool**

After a system message introduces a server tool into a Claude Messages API conversation, check whether the tool is gated by a beta header of its own. If so, that header has to accompany each subsequent request in the conversation, and sending it just once isn't enough. In the Python SDK, that means keeping it in the `betas` list passed to `client.beta.messages.create`. The rule applies to dated tool types placed in a `tool_definition` under the `inline-tools-2026-09-15` beta.